**Using Claude Platform on AWS: can data science just get its own keys?**

*I sketched a layout where engineers have developer access, data science has separate API keys, and support gets limited access for customer tools. We're on Claude Platform on AWS. I assumed workspaces behave identically everywhere.*

That assumption needs checking. All three parts of your sketch depend on workspace roles and API keys, and both work differently on Claude Platform on AWS. The same is true of Claude Models on Google Cloud (Anthropic managed). Team isolation is a common use of workspaces, but look at how access works on your cloud platform before you plan the workspaces, then confirm that each team's arrangement fits. Doing it in that order keeps the design from resting on role or key behavior that differs there.